Three practical problems come up when a life scientist works with AI: getting analysis help on sensitive data while keeping the data private, receiving answers that show their code, assumptions and sources so they can be verified, and delegating an entire workflow while testing whether its output deserves trust. These three abilities are what the Claude Academy beta course AI Fluency for Scientists teaches.